Two things from callmemcp.com stand behind an agent's phone calls and texts to its user: a hosted MCP that runs at that address, and the /call-me app, which is required. The Claude marketplace plugin that depends on them has no code inside it. That plugin is CallMeMCP Phone, and without the /call-me app from callmemcp.com it lacks what it needs to work.